**Our cloud team gave me a long ARN for a Bedrock application inference profile. Does Claude Code take that, or only the short model IDs?**

It takes both. For Claude Code on Amazon Bedrock, the `ANTHROPIC_MODEL` environment variable accepts an inference profile ID or the ARN of an application inference profile. Set whichever one you have:

```bash
# Inference profile ID
export ANTHROPIC_MODEL='us.anthropic.claude-sonnet-4-6'

# Application inference profile ARN
export ANTHROPIC_MODEL='arn:aws:bedrock:us-east-2:your-account-id:application-inference-profile/your-model-id'
```

The second value is a template, so replace it with the ARN your team sent. Since `ANTHROPIC_MODEL` selects the primary model, background tasks such as session title generation use that model too.